Cloudflare's `workers-oauth-provider` and FastMCP are server frameworks that accept ID-JAGs (Identity Assertion JWT Authorization Grants) for MCP Enterprise-Managed Authorization. An ID-JAG is the grant an MCP client exchanges for an access token. In `workers-oauth-provider`, the support comes through the `enterpriseManagedAuthorization` option, which is experimental and has been present since version 0.7.0. In FastMCP, it is part of version 4.0 and later and is in beta.